The Opus checkpoint block becomes a pitfall when installed as a default. It is system prompt text that makes an Opus executor consult the stronger advisor model more often through the Claude API's beta advisor tool. Anthropic tested a close variant and saw pass rates rise by roughly 7 to 10 percentage points on under-calling tasks. The same variant caused Opus to over-call on tasks whose first action needs no planning, and a mixed workload came out roughly flat. Add it only after observing Opus skip consults that would have helped.